**Does `POST /rooms/content/digital_signage/contents` upload an image for Zoom Rooms signage?**

No, that call adds a digital signage URL; its operation ID is `AddadigitalsignageURL`. Images and videos are added through a different endpoint, `POST /zrdigitalsignage/files`.

The Zoom plugin for Claude lists the content item operations of the Zoom Rooms Content API this way:

```
GET    /rooms/content/digital_signage/contents               # list items
POST   /rooms/content/digital_signage/contents               # add a URL
GET    /rooms/content/digital_signage/contents/{contentId}   # get an item
PATCH  /rooms/content/digital_signage/contents/{contentId}   # update item attributes
DELETE /rooms/content/digital_signage/contents/{contentId}   # delete an item
```

`GET` on the collection path lists Digital Signage content items. On a single item, `PATCH` updates the item's attributes. The base URL is `https://api.zoom.us/v2`.